**`claude ultrareview [target]`**

`claude ultrareview [target]` runs Claude Code's ultrareview feature non-interactively against a target and prints the review's findings to stdout. Its exit code is 0 on success and 1 on failure. Two flags shape the run: `--json` outputs the raw payload, and `--timeout <minutes>` replaces the default timeout of 45 minutes.

```
claude ultrareview 1234 --json
```